Live fragments and the parsed result of a tool call can come from one Claude API request. With the Anthropic Ruby SDK, open a new stream with `tools:` (here the variable `tools` holds the definitions), print fragments during the event loop, then read the parsed input from the final message. The calls involved are `stream.each` and `stream.accumulated_message`, in that order.

```ruby
stream = client.messages.stream(
  model: :"claude-opus-5-6",
  max_tokens: 64000,
  tools: tools,
  messages: [{ role: "user", content: "Check the weather in Oslo" }]
)

stream.each do |event|
  print(event.partial_json) if event.is_a?(Anthropic::Streaming::InputJsonEvent)
end

stream.accumulated_message.content.each do |block|
  puts block.input if block.type == :tool_use
end
```